**The prompt-cache line in Claude Code's `/cost`**

`/cost` gained a per-session prompt-cache line in Claude Code 2.1.251, released August 28, 2026. The line reported four things about the session's prompt cache: the hit ratio, the misses, the tokens re-cached, and whether the cache was warm or cold.

```
/cost
```

Alongside it, the release added a matching `prompt_cache` object so that status line scripts could use the same information.